Proud of his research memo, counsel at an auto-parts maker wants to put its reasoning into a letter to a distributor so the other side sees how strong the case is. The `demand-draft` skill, from the litigation-legal plugin in Anthropic's claude-for-legal repository, checks for this in item 5 of the pre-draft gate, a checklist that runs before any drafting. The item is the privilege waiver scan:

```
5. Privilege waiver scan
   Will any sentence in the draft reveal the substance of our internal legal analysis (not just the conclusion)?  [y/n]
   If yes, rephrase before drafting.
```

The line it draws is between the conclusion and the substance of the internal analysis behind it. His memo's reasoning falls on the substance side, so the answer is yes and the wording must be rephrased first. The skill exists partly to prevent a letter that waives privilege because no one paused to check.